**Q: Endor Labs plugin for Claude Code: which operating systems, and how do I log in?**

The Endor Labs Agent Kit plugin supports macOS, Linux, and Windows, and on macOS it covers both Intel and ARM machines. For signing in to Endor Labs, it handles two methods. One is browser-based OAuth, where you authenticate through a web browser. The other is API key credentials. The plugin takes care of authentication by either route as part of automating the setup of endorctl, the Endor Labs CLI that it installs and configures.